**My Claude Code plugin only works on certain versions of Claude Code. Can I declare that somewhere so people don't load it on the wrong one?**

Yes. Since Claude Code 2.1.323, a plugin's `plugin.json` can include `engines["claude-code"]`, which states the range of Claude Code versions that the plugin supports. When Claude Code's version falls outside the stated range, the plugin is not installed, not updated and not loaded.

The field also affects which release of the plugin a user gets. Install and update both pick the newest plugin version that fits, so a plugin release whose range excludes the user's Claude Code version is passed over for the newest one whose range includes it.